The `raise` statements in hand-written message thread code (beta, the Claude Messages API's briefly stored conversations) mark which failures go back to the caller. Both Python handlers catch `anthropic.APIStatusError`. The create handler absorbs a single code, read with a small `error_code` helper that returns the `error_code` from the error's `details`:

```python
except anthropic.APIStatusError as e:
    if error_code(e) != "thread_unsupported_request":
        raise
    threaded = False
```

The continue handler absorbs four: `thread_not_found`, `thread_already_continued`, `thread_continue_in_flight` and `thread_unsupported_request`. Any other code, or no code, propagates.